**What does Helm still wait on after the servers come up?**

*Post-restore on Kubernetes, self-hosted Claude Managed Agents. Servers are ready, yet `helm upgrade` fails. Something else must be running.*

A Job runs after the servers start and checks each environment's key against the database. A key created after your backup isn't in the restored database, so the Job fails and that key may need replacing.

To confirm, open a second terminal and set `$server` to the server's Deployment name:

```bash
server=$(kubectl -n cma-server get deployment -l anthropic.com/role=server -o jsonpath='{.items[*].metadata.name}')
```

Rerun the server's `helm upgrade`, and while it waits, read the Job's log there:

```bash
kubectl -n cma-server logs job/$server-environment-<environment-name>
```

The name comes from `environments` in your server values file.